Seating rules for a wedding-planning app sit in a loose file called `notes.txt`, and the developer wants Claude to pick them up whenever a seating question arrives.

An Agent Skill does this: it packages instructions that Claude uses automatically when relevant. Every Skill requires a `SKILL.md` file that opens with YAML frontmatter between `---` lines. The required fields are `name` and `description`. A Markdown body follows, with a title, step-by-step guidance, and concrete examples of use:

```markdown
---
name: seating-planner
description: Builds reception seating charts from a guest list. Use when the user asks to seat guests or rearrange tables.
---

# Seating Planner

## Instructions
1. Group guests by household.
2. Fill each table up to its listed capacity.

## Examples
"Seat these 80 guests at ten tables."
```

The rules from `notes.txt` move under `## Instructions`, and sample requests go under `## Examples`.